The managing partner of a mid-sized firm hesitates to approve any AI tool, having heard of chatbots that refer to made-up court decisions. Steno, the legal support company behind the transcript analysis platform Transcript Genius, had the same worry in view. Dan Anderson, its Co-Founder and Chief Technology Officer, said: "We've heard horror stories of other models citing cases that don't actually exist. We want to build trust with our customers, and working with a high-integrity model like Claude helps preserve that trust." The model that Steno chose was Claude 3 Opus. Anthropic's case study on Steno notes that attorneys need to trust a system before they can rely on it, and that the legal world has been rightfully skeptical of many players in generative AI.